**The six sections of AI Fluency for Scientists (beta)**

AI Fluency for Scientists (beta), a Claude Academy course, is organized into six sections, in this order:

1. Lay the groundwork
2. Give AI the context and goals it needs
3. Build good habits for working with AI
4. Learn to work agentically
5. Find the edge of Claude's evolving capabilities
6. Set benchmarks for the progress that matters to you